A founder raising money is tired of spending the first call with each investor explaining the basics of her business. One fund that set out to skip that stage is Airtree, which backs founders in Australia and New Zealand and meets thousands of companies every year. Partner Jackie Vullinghs told Anthropic that Airtree's company research Skill in Claude Cowork lets its investors go deep from the very first conversation rather than spending it on introductions. Vullinghs called founder meetings the clearest example of a wider point: Cowork hasn't changed what Airtree does, but it has changed what the firm can do with the time it gives back. According to Vullinghs, Airtree's founder surveys say founders choose the firm for the depth of its relationships and its understanding of their business, and Cowork is a tool used to reinforce that.